Priya runs IT for a logistics company on Claude's Enterprise plan. Dispatchers already search their mail through Claude, but they still copy its drafted replies into Outlook by hand. Priya wants the dispatch leads, and only them, to have Claude do the sending.

The write tools of Claude's Microsoft 365 connector cover this: they let Claude send email, manage calendar events, create and update files, and send Teams messages. On Team and Enterprise plans, an admin opens Organization settings > Connectors, finds "Microsoft 365," and picks Always allow, Needs approval, or Blocked for each write tool. Each change applies as soon as it is saved. Since her plan is Enterprise, Priya can enable write tools for a subset of users through custom roles. If the tenant consented before write tools or the Teams write tools launched, a Microsoft Entra Global Administrator must first approve the updated permissions.